Imagine a long design chat about a recipe app in which the opening discussion can be condensed but the last two answers must reach Claude unaltered. The Claude API handles this by summarizing the early turns through on-demand compaction while the application resends the newest turns verbatim after that summary. This approach is named keep-tail compaction. It is currently in beta, and `compact-2026-09-04` is the beta header that turns it on.